**Q: We use Claude-issued auth. I removed a contractor from our Claude organization, so they're fully cut off from the connected tool now, right?**

Not fully. With Claude-issued auth, the beta option of Enterprise-managed auth on Team and Enterprise plans in which Claude signs members into connectors itself, removing someone from your Claude organization stops Claude from signing them in. You should also remove them from the connected service. In addition, any existing session ends only when the connector's access token expires or is revoked, and the connected authorization server manages that token's lifetime. For your contractor, the remaining step is removing their account on the connected service's side.